**Q: Can you walk me through the order of operations for a Zoom bot joining an external meeting after February 2026?**

For external meetings, the bot-authentication reference in the partner-built Zoom plugin gives four steps. Generate the JWT signature, which is always required. Get an OBF (On-Behalf-Of) token for the meeting number. Wait for the authorizing user to join, using retry logic, because the token requires that user's presence. Finally, call `ZoomMtg.join` with `obfToken`:

```javascript
const signature = await generateSignature(sdkKey, sdkSecret, meetingNumber, 0);

const obfToken = await getOBFToken(accessToken, meetingNumber);

// ... implement retry logic ...

await ZoomMtg.join({
  signature: signature,
  sdkKey: sdkKey,
  meetingNumber: meetingNumber,
  passWord: password,
  userName: "Meeting Bot",
  obfToken: obfToken,  // For external meetings
});
```

Your app supplies the `generateSignature` and `getOBFToken` helpers.